**Why load-test sessions are missing from `connections/list`**

During a multi-session MCP Inspector load test through mcpdo, `connections/list` shows none of the additional sessions, and they are gone once the run is over. The daemon creates them temporarily from the stored settings and credentials of a connection you must already have opened, whose own client serves as session one. An existing subscription to the `--load-subscribe` resource, held by a live `resources/subscribe` stream, is used for listening and kept after the run. The flags that open such sessions are `--load-subscribers`, `--load-churn` and `--load-connections`.